A freelance developer built a PHP booking assistant for a dental practice. He wrote his own loop for handling Claude's tool calls, plus glue code for turning replies into a fixed data shape. Both pieces keep breaking, and he would like to delete them. His project uses version 0.6.0 of the Anthropic PHP SDK (anthropic-sdk-php).

The next release has what he needs. Version 0.7.0, dated 2026-03-16, added a tool runner and structured output helpers for messages. The tool runner arrived as a beta feature, which he should note before relying on it for the client. The same release made the thinking display setting (`thinking-display-setting`) generally available. Upgrading to 0.7.0 or later lets him swap his loop for the beta tool runner and his glue code for the helpers.